A graduate student running a small linguistics project on the Anthropic API heard in September 2024 that projects could now be split into separate environments. He assumed the feature was reserved for big companies, and he was unsure what the first step would be.

The feature was Workspaces, separate environments in the Anthropic API Console for organizing resources, access and limits. At their launch on September 10, 2024, Anthropic made Workspaces available to all Anthropic API users in the Console, so a small academic project qualified too. To get started, a developer creates a Workspace with a workspace-scoped API key, that is, a key tied to that particular Workspace. Anthropic also pointed users to detailed guides in its Help Center for further instruction.